**When exactly does the security-guidance plugin look at Claude's code?**

*I'm curious whether it's one scan at the end of the session or something more continuous. I'd like to know what to expect while I'm working in Claude Code.*

There are three checkpoints, each going to a different depth:

1. **Each file edit:** a fast pattern match for risky calls. No model is called.
2. **End of each turn:** a model review, run in the background, of everything that turn changed. A turn is one round in which you send a message and Claude works and replies.
3. **Each commit or push Claude makes:** a deeper agentic review that also reads the surrounding code.

The security-guidance plugin's third layer covers only commits and pushes Claude runs through its Bash tool, so commits from your own shell are not reviewed.